A customer support lead receives a weekly report built by a contractor. She does not write SQL and cannot audit the query, so she wants to know which patterns in the output should make her stop and ask questions.

The `/validate-data` skill in Anthropic's Data Analyst plugin names five red flags that warrant investigation:

- Any metric that changed by more than 50% period-over-period without an obvious cause
- Counts or sums that are exact round numbers
- Rates exactly at 0% or 100%
- Results that perfectly confirm the hypothesis
- Identical values across time periods or segments

All five can be seen in the results themselves. If her report shows exactly 1,000 tickets, a 100% resolution rate, or the same wait time for every team, the skill treats each as a reason to investigate. She can pass the report to `/validate-data`, which accepts a document in the conversation.